Before Tom lets anything touch his roofing company's customer database on a schedule, he wants to know exactly what happens each time it runs.

Standing mode, the scheduled sweep of the crm-autopilot skill in Anthropic's small-business plugin, sets out seven steps for Claude on every run:

1. Pull everything since the last run: sent and received mail with external contacts, completed calendar events and new call transcripts.
2. Resolve each item to a contact and a deal.
3. Log the activity.
4. Extract structured fields and propose updates.
5. Find deals that have gone quiet and draft the next touch, meaning the next message to that customer.
6. Refresh the next-step queue, which tracks each open deal's owner, next action and date.
7. Report what needs the owner.

Tom's emails and meetings get logged, while field updates are proposed to him and follow-up drafts wait for his approval.